**What does StudyFetch do with lectures and textbooks, and at what volume?**

StudyFetch's Claude-powered platform handles course content in three ways. It analyzes and summarizes lectures, textbooks and course materials. It generates comprehensive study guides and notes. It also creates personalized practice tests based on the content of a course. Anthropic's case study on StudyFetch groups these functions under "Content Processing," one of the learning modalities the platform supports alongside interactive learning and study tools. On volume, the case study reports that with Claude, StudyFetch processed and analyzed thousands of lectures and course materials daily.